**`BetaComplianceSettingsState`**

`BetaComplianceSettingsState` is a union type, meaning a value that takes one of several object shapes, in the Claude API's beta Compliance Settings. It has two members. `BetaComplianceSettingsStateEnabled` carries `type: "enabled"`, and the default for that field is `enabled`. `BetaComplianceSettingsStateDisabled` carries `type: "disabled"`, and its field defaults to `disabled`.

```
BetaComplianceSettingsState =
  BetaComplianceSettingsStateEnabled or BetaComplianceSettingsStateDisabled
```